A request to turn a disabled Claude API key back on has to say which key it means. It does so by placing the key's ID, as a string, in the URL between `api_keys/` and `/enable`. In the Enable API Key endpoint, `POST /v1/organizations/api_keys/{api_key_id}/enable`, that path parameter is called `api_key_id`, and there is no other path parameter. A caller may also send the string header `anthropic-version`, though it isn't required.